As a setting, `event_deltas[]` belongs to a single stream connection in Claude Managed Agents (beta). It is not stored for the session. Passing it makes that connection emit the preview events `event_start` and `event_delta`; a connection opened without it gets the buffered events, such as the complete `agent.message`, and no previews. In the Python SDK, the opt-in is an argument of each stream call:

```python
with client.beta.sessions.events.stream(
    session.id, event_deltas=["agent.message"]
) as stream:
    for event in stream:
        print(event.type)
```